A network engineer receives a ticket: a new Linux server in a segment that blocks outbound traffic by default is going to execute Claude Code sessions. She has to decide which destinations to open.

The server will be a runner host for a Claude Code self-hosted environment, a public beta feature on Team and Enterprise plans that runs cloud sessions on the organization's infrastructure. For a first setup, the host needs outbound HTTPS to these destinations:

- `api.anthropic.com`
- `claude.ai` and the download hosts it redirects to, for installing Claude Code
- the git host, for cloning the repository

Allowing `claude.ai` alone doesn't cover the install, since the redirect targets must be reachable too. She should also confirm that the host's clock is synchronized to real time, for example with NTP.